A `headersHelper` on a plugin entry, the command that generates HTTP headers for its archive download, makes Claude Code refuse that plugin in three install paths: installing several plugins at once, installing from a plugin suggestion, and installing it as another plugin's dependency. Claude Code directs the user to the refused plugin's own view in `/plugin`. The other plugins in a bulk install still go through. A plugin that depends on the refused one fails to install until the user installs the refused plugin by itself.